Henrik builds a development container and deliberately places Claude Code in a custom tools directory that he manages himself. The tool warns him about its installation, although he knows precisely where it lives and why.

Setting `DISABLE_INSTALLATION_CHECKS` to `1` disables Claude Code's installation warnings:

```bash
export DISABLE_INSTALLATION_CHECKS=1
claude
```

This fits Henrik because he is manually managing the installation location, which is the only situation in which the variable should be used. It can mask issues with standard installations. A colleague who installed Claude Code the standard way and sees a warning should therefore leave the variable unset, and Henrik keeps the line in his container's setup rather than in a profile that others copy.